**Can the existing EFS project send this customer's requests?**

No, not when the end customer holds their own key and bucket. The project in which a platform saved its bucket is ruled out for that customer's Messages API traffic. A suitable project has no EFS bucket set, and no other organization uses it for EFS. Otherwise requests might fail, or the customer's data might never reach their bucket. The Anthropic account team sets up these request-sending projects on the platform's request, for Enterprise Frontier Safeguards (EFS), in beta on Claude Models on Google Cloud (Google managed).